Spot the decline, resend elsewhere, and stay there: that sequence is how an application on Claude Platform can get past a refusal, which is a request that a Claude model declined. The spotting takes place in code that the developer writes. The resend goes to a second model, and that second model then holds the rest of the conversation. Anthropic works through these three steps, in this order, in an example named "Retrying a refused request on another model."